A Python application that wants its file-search tool found on demand writes the definition as usual and appends `"defer_loading": True`. It then places one extra entry in `tools`, with only a `type` and a `name`, so that `claude-opus-5-6` can search the catalog using regex patterns. That extra entry is the Claude API's tool search tool, `tool_search_tool_regex_20251119`.

```python
client = anthropic.Anthropic()

response = client.messages.create(
    model="claude-opus-5-6",
    max_tokens=2048,
    messages=[{"role": "user", "content": "Find the budget notes in my workspace."}],
    tools=[
        {"type": "tool_search_tool_regex_20251119", "name": "tool_search_tool_regex"},
        {
            "name": "search_files",
            "description": "Search through files in the workspace",
            "input_schema": {
                "type": "object",
                "properties": {"query": {"type": "string"}},
                "required": ["query"],
            },
            "defer_loading": True,
        },
    ],
)
```